Interleaved thinking is a Claude API capability that lets Claude think between tool calls, including after it receives tool results. A request that uses adaptive thinking, where Claude sets its thinking allocation dynamically, gets interleaved thinking automatically. With manual extended thinking, whether interleaved thinking is supported depends on which model handles the request.